**`SubagentStart` and `SubagentStop` hooks in Claude Code**

`SubagentStart` and `SubagentStop` are two Claude Code hook events that you configure in `settings.json`. They respond, in the main session, to the lifecycle of subagents, the specialized assistants that handle a task in their own context window. `SubagentStart` fires when a subagent begins execution, and `SubagentStop` fires when a subagent completes. Each event accepts a matcher whose input is the agent type name, so a hook can target specific agent types. The `web-fetch` subagent is an exception to how these hooks work.